**Decision guide: which m5-onboard script fits the device?**

The m5-onboard skill, from the cwc-makers plugin, provisions M5Stack ESP32 devices with UIFlow 2.0 firmware and MicroPython apps. It chooses a script according to the state of the device.

**Is the device fresh or unknown?** Run the full sequence of detect, identify, flash and install apps with the default command:

```
python3 scripts/onboard.py --apps buddy
```

`onboard.py` is the main orchestrator. It drives the sub-scripts in order and handles the handoffs between them, which include waiting for reboots, capturing the MAC and reporting progress. The skill prefers calling it directly over stitching sub-scripts together, unless the user asks for a partial run.

**Is it already flashed, and only the apps need installing or refreshing?** Skip the re-flash:

```
python3 scripts/install_apps.py --port <PORT> --src buddy
```

Here `<PORT>` is whatever the detection script, `detect.py`, printed on the last full run, such as `/dev/cu.usbmodem1101`, `/dev/ttyACM0` or `COM3`. The `--src` option also takes any path to a directory of `.py` files.

**Is it flashed, but something feels broken?** Run `smoke_test.py`, which checks I2C, the LCD, the speaker and the buttons. The same script serves a user who wants to know what is on the bus or what the device can do.

**Which port should be used?** With `--port` omitted, `detect.py` picks the most likely candidate. That is either a native-USB ESP32-S3 (`/dev/cu.usbmodem*` on macOS, `/dev/ttyACM*` on Linux, `COMx` on Windows) or, on older boards, a CH9102/CP210x UART bridge. Bluetooth-serial ports are filtered out, and the script asks when several candidates are present. The skill gives Claude a matching rule: when multiple devices are plugged in, ask which port to target and do not guess.